Thinking on Claude Managed Agents is on by default, and under that default the model chooses when to think. Anthropic's internal defect-search benchmark, which looks for planted defects in Python package source, left thinking at this platform default. Its single-model runs and its orchestrator runs therefore had thinking available, with the model deciding when to use it.